When one of Tomás's agents finishes, he wants the lead session to hear about it without his typing anything. The agent state pattern in the plugin-settings skill, part of the plugin-dev toolkit for Claude Code plugins, handles this in a hook written as a bash script. The script takes the YAML frontmatter of the settings file, pulls out `agent_name` and `coordinator_session` with `grep` and `sed`, and sends a line of text to the coordinator through `tmux send-keys`. Here `$FILE` is the settings file, such as `.claude/multi-agent-swarm.local.md`:

```bash
FRONTMATTER=$(sed -n '/^---$/,/^---$/{ /^---$/d; p; }' "$FILE")
AGENT_NAME=$(echo "$FRONTMATTER" | grep '^agent_name:' | sed 's/agent_name: *//')
COORDINATOR=$(echo "$FRONTMATTER" | grep '^coordinator_session:' | sed 's/coordinator_session: *//')

# Send notification to coordinator
tmux send-keys -t "$COORDINATOR" "Agent $AGENT_NAME completed task" Enter
```

With `agent_name: auth-agent` and `coordinator_session: team-leader`, the `team-leader` target receives "Agent auth-agent completed task".